# Worked example: routing web fetch through a company MCP server

A team running Claude Desktop on 3P has a local MCP server with a tool called `fetch_page`, and wants Claude's web fetch to use it for every page. The entry in `managedMcpServers`:

```json
{
  "name": "web-proxy",
  "transport": "stdio",
  "command": "/opt/acme/web-proxy",
  "toolTimeoutSec": 60,
  "icon": "data:image/png;base64,<encoded image>",
  "replacesBuiltinTools": { "WebFetch": "fetch_page" }
}
```

`replacesBuiltinTools.WebFetch` names a tool that returns a page as text and receives the address in an argument named `url`. Left unset, Claude Desktop keeps its own fetch. Only one server may carry this setting; a second one turns web fetch off. Anyone who was given `web-proxy` and has switched it off loses web fetch too. The server alone decides which sites it reaches, since neither `allowedEgressHosts` nor the sandbox restricts it.

The team also lists `WebFetch` in `disabledBuiltinTools`, to cover older versions, Claude Code used outside the app, and groups that do not have this server. Its rules and hooks name `WebFetch`, not `fetch_page`. Because one of them is a `domain:` deny rule, the tool returns `destination_url` in its structured content; a `domain:` ask rule would demand the same.

The `toolTimeoutSec` of 60 caps each call and replaces `mcpToolTimeoutSec` for this server. It falls inside the accepted range of whole numbers from 5 to 3600, outside which the value is ignored. Progress messages do not lengthen it, and sign-in or consent time during a call uses it up, so a server that prompts for sign-in would need more.

For `icon`, the team encodes a 48 by 48 PNG (JPEG is also accepted) within the 4,096-character limit, staying small because Windows Group Policy fits the whole list into 65,535 characters.